Google Cloud (Google managed), the Agent Platform provider selected with `CLAUDE_CODE_USE_VERTEX`, gives Claude Code partial support for web search and fast mode. Web search works with Opus 4, Sonnet 4, Haiku 4.5, and later models. Fast mode works with Opus 5.6 and Fable 5.2 in the global region and in the US and EU multi-regions. If Agent Platform refuses fast mode, Claude Code runs at standard speed.